**Denied `Delete*`, yet a workspace was archived**

*We deny `aws-external-anthropic:Delete*` for all developers on Claude Platform on AWS. I believed that stopped anyone from retiring a workspace, but someone archived one. How?*

Workspaces have no hard delete. They are retired by archiving, and the IAM action for that is `ArchiveWorkspace`, which authorizes `POST /v1/organizations/workspaces/{id}/archive`. Its name begins with `Archive`, so your `Delete*` deny never matched it.

To shut off every write route under `/v1/organizations/workspaces`, deny these three actions:

```text
aws-external-anthropic:CreateWorkspace
aws-external-anthropic:UpdateWorkspace
aws-external-anthropic:ArchiveWorkspace
```

The read actions, `GetWorkspace` and `ListWorkspaces`, are separate and are unaffected by that deny.